An agent built on `claude-fable-5-2` and another built on `claude-haiku-4-5-20251001` get the same availability when their sessions run on your own hosts. Model choice is not a factor, because the Managed Agents API lists support for all models on the Claude API and Claude Platform on AWS. On every one of those models, beta is the status of the prebuilt self-hosted workers for Claude Managed Agents.